A paint shop lead is investigating panels rejected because the finish looked wrong to the inspector. Nobody recorded a measurement, yet she would like to know whether the process had been sliding for a while. The root-cause-capa skill in Anthropic's Claude for Manufacturing plugin covers this case in its SPC (statistical process control) drift check, which needs measured values because it plots a characteristic against computed control limits. The check is skipped where the NCR, the nonconformance report, has no measurements or carries this flag:

```
is_subjective: true
```

In either case the skill tells Claude to skip the check and say why, rather than substitute a qualitative impression for it. The skill also has any check that could not run reported separately from checks that ran and came back clean.